Someone reviewing several rounds of eval-driven changes to a Claude app usually wants to know first which change won. A custom hillclimb results page, written in addition to `report.html`, answers that before it shows any individual case. It lists what changed in one line, the score on held-out cases together with its interval, the score on train cases, and the hillclimb status table's guardrail and cost columns, and it flags the best entry. This one-row-per-variant listing is the variants table.